**Q: Streaming from the Claude API, I get several deltas in a row with the same `index`. Are those duplicates I should drop?**

Don't drop them. The `index` field is not a per-event counter. As described in the evaluation set of the Claude Cookbook "Retrieval augmented generation" guide (July 2, 2024, written for Claude 3-era models), `index` in a streamed Claude API response identifies which content block a delta applies to. A delta is an incremental change to a content block, such as a new piece of text. Multiple consecutive deltas can carry the same index, which means that they all update the same block. Use the value to apply each delta to the block it belongs to.